**A patient app asked to read scans**

A startup's health education app lets people upload pictures and ask questions, with Claude answering through the Claude API. Users have begun attaching CT and MRI scans and asking what is wrong with them, and the product lead wonders whether to promote this.

Claude is able to analyze general medical images, but complex diagnostic scans, with CTs and MRIs as examples, fall outside what it was designed to interpret. Nothing it outputs should be treated as a replacement for a professional's medical advice or diagnosis.

Anthropic's broader guidance applies too: Claude's reading of an image should always be reviewed and verified, particularly when stakes are high. Tasks that demand perfect precision, or that involve sensitive image analysis, call for human oversight. The team directs scan questions to clinicians and has a person review sensitive answers about general medical images.